**Q: Is the cold-start-interview skill in Anthropic's commercial-legal plugin only for the very first time you use the plugin?**

No, first use is just one of the situations it covers. The skill, part of the anthropics/claude-for-legal repository, is also meant to run when the team practice profile at `~/.claude/plugins/config/claude-for-legal/commercial-legal/CLAUDE.md` is missing, or when that file still contains template placeholders. Its description lists four user phrases that call for it as well: "set up the plugin", "configure commercial contracts", "onboard me" and "let's get started". The profile is the document in which the interview records your commercial contracts practice.